# How to message another session from a Claude Code mod

A Claude Code mod can send plain text to another of your sessions, to a subagent of the current session, or to a teammate in its agent team. The mods API call is `$.session.send({ to, text })`, and it makes the same delivery as the SendMessage tool.

**1. Choose `to` by recipient.**

- Another of your sessions: `{ sessionId }`
- A subagent or teammate: `{ agentId }`, with an id from `$.agent.list()`
- The sender of a message you received: the string address that message came from

**2. Send and check the result.** This JavaScript hook handles a `/ping` command, which you first register with `$.command.register` in a `session.start` hook. The user types a session id after `/ping`, and it arrives as `e.args`.

```javascript
on('command.run', { command: 'ping' }, async ($, e) => {
  const sent = await $.session.send({ to: { sessionId: e.args }, text: 'Status? One line.' })
  if (!sent.isDelivered) $.ui.toast('Not delivered: ' + sent.reason)
  return {}
})
```

The call resolves whether or not anything was delivered. Once the message is queued you get `{ isDelivered: true }`, nothing appears in your session, and the other session's Claude reads `Status? One line.` Otherwise you get `{ isDelivered: false, reason }`, and the toast shows the reason. Returning `{}` prints nothing in the transcript.

**3. Observe outgoing messages if you need to.** The `session.send` event fires when a message is about to leave, whether the SendMessage tool or a mod sent it. It carries `e.to`, `e.text`, and `e.origin.kind`, which is `model` or `plugin`. Return `next(e)` to let the message pass unchanged.

```javascript
on('session.send', async ($, e, next) => {
  if (e.origin.kind === 'model') $.ui.toast('Outgoing: ' + e.text)
  return next(e)
})
```